A sheet-music publisher wants a short preview of each file edit, so an engraver can cancel it before the agent touches a score. The developer builds the preview panel, lets the server evaluate calls, and finds that most edits are finished without any request ever reaching the panel.

That is how the `auto` permission policy in Claude Managed Agents treats a call it determines to be safe. The call executes as it would under `always_allow`: the client is not asked first, no person reviews it, and its effects may not be reversible. The exception is a custom tool, which the application itself runs; that call is delivered to the client marked `allow`.

Review before execution comes from `always_ask`, set on the tool in the `configs` of `agent_toolset_20260401`:

```json
{ "name": "edit", "permission_policy": { "type": "always_ask" } }
```

Each edit then waits for a `user.tool_confirmation` event.